Seth Hain, SVP of R&D at Epic, told Anthropic that the user experience of healthcare AI needs to continue to adapt. In his view, the AI in use today should help acclimate people across healthcare to what is still coming. He said a number of people at Epic spend a lot of time thinking about how product design evolves through these stages as models and agentic capabilities improve, and helping users activate the tools effectively.